An operations lead at a medical device company hears that Claude can draft trial protocols. He downloads the `clinical-trial-protocol-skill` ZIP file and plans to hand it to the whole regulatory team that afternoon without opening it.

He should open it first. The Clinical Trial Protocol Draft Generation skill is a sample, offered as a starting point to customize for one's own use cases. Before using it, he should review its README.md file. Before uploading it to Claude.ai, he should go through the skill thoroughly and make edits so that it fits his organization's workflows. An individual user follows the same order: download the ZIP file, review the skill, adjust it to their own workflow, and only then upload it. The skill generates an initial phase 2 or 3 protocol draft from early device or drug documentation.